Moneytree is a plugin listed in the Claude marketplace, at claude.com/marketplace/plugins/moneytree. Its tagline reads "Explore your financial data through conversation". According to the listing, connecting Moneytree to Claude brings all of a user's finances into one place, where they can be explored by asking questions. The listing page offers an "Add to Claude" link.